**Prompt cache: what switching to `"adaptive"` does to it**

The prompt cache on the Claude API treats a request's thinking settings as part of the cached prompt. Replacing extended thinking (`thinking.type` `"enabled"` with `budget_tokens`) with adaptive thinking (`thinking.type` `"adaptive"`) alters those settings, so the first request sent afterward misses the cache. The reverse move has the same effect: on Claude Opus 4.6 or Claude Sonnet 4.6, rolling back by restoring the budget between turns makes the next request miss as well.